An arrow chain such as A → B → fails is short, but it is the wrong way for Claude Fable 5 to shorten a report, and so are fragments, abbreviations and jargon. The better method omits any detail that would leave the reader's next step unchanged, since being readable matters more than being concise. Order counts as well: the result or finding goes in the first sentence, and reasoning follows. A brevity prompt asks Claude Fable 5 for both habits.